Before a sprint, the lead of a map-tile rendering team needs a checklist for getting an agent's commands to run on the team's own render box. Claude Managed Agents does this with a self-hosted sandbox, and the setup has four steps:

1. Create an environment with `config: {type: "self_hosted"}`. It returns an ID of the form `env_...`.
2. In the Console, generate an environment key on that environment's page. It looks like `sk-ant-oat01-...` and goes into `ANTHROPIC_ENVIRONMENT_KEY`.
3. On the render box, run a worker, the process that polls Anthropic's work queue and executes tool calls. Use the SDK's `EnvironmentWorker.run()` or the CLI's `ant beta:worker poll`.
4. Create sessions that reference `environment_id=env_...`.

The last step needs no special handling, since sessions point at a self-hosted environment exactly as they point at a cloud one.